**Our dispatcher looks up a handler by the `name` on each call block, and it just crashed on `tool_search_tool_regex`. Should we stub a handler that returns an empty result?**

Don't stub it. Have the dispatcher branch on the block's `type`. With tool search on the Claude API (the feature that lets Claude 4.5 and later models look up tools on demand), two kinds of call appear in a response.

The `server_tool_use` block, with an ID like `srvtoolu_01ABC123`, is the search. Anthropic's servers have already run it, and it must never receive a `tool_result`. If you send one, even an empty one, the API rejects the request.

The `tool_use` block, with an ID like `toolu_01XYZ789`, calls a tool that Claude discovered. Your code runs that tool and returns a `tool_result`, exactly as in standard tool use.